**Purpose and warning of the computer use reference implementation**

Anthropic's computer use reference implementation provides what a developer needs to start experimenting with Claude's computer use, in which Claude requests mouse, keyboard and screenshot actions, in a safe, contained environment. It runs in a Docker container. Its chat panel displays a warning: never give access to sensitive accounts or data.